A procurement lead has been asked to draw up criteria for picking an AI model for her company's hiring tool. Before writing the scorecard, she looks for an example of how another recruiting business made the same decision.

micro1 offers one. According to Anthropic's case study, the recruiting company evaluated multiple AI models for its technical interviewing platform and then selected Claude, citing three factors. The first was that Claude demonstrated a superior understanding of technical concepts in micro1's evaluation. The second was a straightforward implementation process. The third was Claude's ethical foundation, which aligned with micro1's values. These are micro1's own reasons as Anthropic recounted them. The procurement lead can turn them into three rows on her scorecard: technical comprehension, ease of implementation, and fit with company values.